**Two colleagues, one block, two different cards**

Kenji works the help desk at a logistics company. Two dispatchers hit the spending cap on the company's LLM gateway on the same afternoon and sent him screenshots of Claude Desktop's Claude tab. One shows a card about billing. The other shows a generic failure with a button to try again.

The app version explains the difference. When a gateway returns HTTP `402`, the Claude and Code tabs show a **Billing issue** card, with the gateway's message placed below the app's own explanation. In the Claude tab, that card requires Claude Desktop 4.4212.0 or later. Earlier versions show the gateway's message there in a **Something went wrong** card with a **Try again** button.

Kenji updates the second dispatcher's app to 4.4212.0 or later so that both see the **Billing issue** card.